**"Learn to work agentically"**

"Learn to work agentically" is the fourth part of AI Fluency for Scientists, a beta Claude Academy course. It observes that in a chat you direct every step, so the AI saves you time only while you are there. Working agentically means handing over a whole workflow and knowing whether the result can be trusted. Learners end with a tested skill that does part of their work their way, and an agent that reports on their field weekly.